**Citation rules compared: estate figures, meeting facts and relationship signals**

Anthropic's Claude for Financial Advisors plugin includes a `/pre-meeting` skill that prepares advisors for client reviews. The skill expects the facts in its prep document to be traceable, but the form of the citation depends on where a fact came from.

*Estate and tax figures* come from the estate platform, for example Wealth.com. Each is cited to that platform and to its tax year. The prohibition attached to them concerns arithmetic: Claude must not recompute a figure or estimate one it was not given. The look-back report that supplies these figures exists for filed tax returns only, never for a trust, will or other estate document.

*Meeting facts* come from the meeting-intelligence tool, for example Zocks. They are cited by meeting date, plus the meeting ID when the tool returns one. Here the prohibition concerns attribution. Zocks integrates with other systems, but the skill states that its MCP tools expose only Zocks's own meeting data. Claude therefore never credits a CRM or planning system with a fact that the Zocks MCP itself didn't return.

*Relationship signals*, the observations about the client relationship that get their own part of the prep doc, can come from either system. A signal from the meeting-intelligence tool carries the date and, if returned, the meeting ID. A signal from the CRM carries the field name, in wording such as "per CRM notes field". The rule for unsupported material is exclusion: in the skill's words, "A signal with no source behind it doesn't go in the doc."